A busy time range may not fit in a single page when polling the Compliance API Activity Feed on Claude Platform by window. A client can shrink the range, or it can continue through it, copying `last_id` from each response into the `after_id` parameter of the following request. The flag that drives this is `has_more`: `true` means the window might contain further pages, and `false` is the point to stop.